A product manager at a pet supplies company has a spreadsheet export of the catalog and wants something rough to show colleagues. Saying "prototype" or "demo" to `/scaffold-commerce-agent`, a command in the commerce-builder Claude Code plugin from anthropics/commerce-agents, selects its prototype lane. Out of the twelve interview questions, that lane asks only 1 (role), 2 (language), and 10 (domain), plus where the data is. Her CSV export counts as an answer, and so would a JSON one. Everything else takes its default, and the console serves as the shell.

The reading before coding is shorter too. The lane needs only the role's `backend.py`, `types.py`, `config.py`, and mock, plus two more files from the reference repository:

```
docs/backends.md
examples/retail/api/agent_config.py
```